**Q: Will any MCP server and any OAuth server work with workload authorization grants? Ours is at `http://`, has a `%20` in the path, and sits behind Keycloak.**

Not as it stands. For workload authorization grants (beta) in self-hosted Claude Managed Agents, the MCP server has to meet these conditions:

- It uses the streamable HTTP transport.
- Its URL is `https`.
- The URL has no query.
- The URL has no `%` character.

Your address fails twice, on the `http` scheme and on the `%20`. A URL shaped like `https://mcp.example.com/tickets` qualifies.

On the OAuth side, the authorization server must be one that fits grants. The open-source Keycloak server is also an option, though it needs extra setup.